A pottery-glaze calculator runs staging and production in separate workspaces. Its developer hopes to take a month-old response `id` from staging and have a production request compared against it. That plan does not match how cache diagnostics on the Claude API keeps its data.

For each request that includes the `diagnostics` object, the API stores a fingerprint. It holds only cryptographic hashes and token-count estimates, never raw prompt content. It is retained for a limited time, to allow comparison against the next request. It is scoped to the caller's organization and workspace, and it is not used for any other purpose.

The intended pattern is consecutive calls inside one workspace: the first sends `"previous_message_id": null`, and each later call sends the `id` of the response before it. Cache diagnostics is stable on the Claude API and Claude Models on Google Cloud (Anthropic managed), with supported models that include `claude-sonnet-4-6`.